**Q: New to evals. Can "correct behavior" for an Agent Skill be plain sentences, or does it need code assertions?**

Anthropic's sample JSON evaluation uses plain sentences as a simple rubric:

```json
{
  "skills": ["pdf-processing"],
  "query": "Extract all text from this PDF file and save it to output.txt",
  "files": ["test-files/document.pdf"],
  "expected_behavior": [
    "Successfully reads the PDF file using an appropriate PDF processing library or command-line tool",
    "Extracts text content from all pages in the document without missing any pages",
    "Saves the extracted text to a file named output.txt in a clear, readable format"
  ]
}
```

Here `skills` names the Skill, `query` is the task, `files` lists the inputs, and `expected_behavior` holds the rubric: read the PDF with a suitable library or command-line tool, cover every page, save to output.txt. Be aware that there is currently no built-in way to run such evaluations, though you can create your own evaluation system.